The three sampling parameters, `temperature`, `top_p` and `top_k`, have no place in a Messages API request to Claude Sonnet 5.6. Including any one of them can make the request fail with a 400 error. The fix is omission: remove all three from the request. Shared helpers or default configurations that attach these fields to every call need the same cleanup before they are used with `claude-sonnet-5-6`.